The list that came back from a car-rental company's infrastructure team has Google Cloud projects under friendly names, and the developer of its fleet-damage report tool can't use it as written. Anthropic's Enterprise Frontier Safeguards (EFS, in beta) application wants project numbers for Google Cloud. He asks the cloud admins to redo the list and to include the IDs of everything else that uses Claude: the company's other Claude organizations, AWS accounts and Azure subscriptions.

He adds a column for who uses each account. When a cloud account is linked in the application, the Verification Portal, Anthropic's site for applying to programs, can ask whether it's for internal use or customer use. Changing that answer later can take a support request, so he settles it for each account before linking.